Two colleagues at a private equity firm need the same kind of rival-comparison slides. One has a presentation open in PowerPoint all day; the other prefers to type requests into a conversation and get a file back. They wonder whether they will end up with different processes.

The competitive-analysis skill in Anthropic's anthropics/financial-services repository works in both places. In the PowerPoint add-in, the deck is open live and slides are built directly into it. In chat, a `.pptx` file is generated, or slides are built into one that the user uploaded. The skill tells Claude to identify which environment it is in before starting, and gives the reason in one line: "the mechanics differ, the workflow doesn't." Both colleagues therefore go through the same scoping, outline approval and standards.